Anthropic's guide "Building always-on agents," dated November 13, 2026, reported a resurgence of always-on agents, which are agents that manage context across sessions and act without direct supervision. It attributed the resurgence largely to recent model advancements that made such agents more practical to run. The first was better judgment: the guide said the latest models were more reliable at understanding user intent and knowing when to check in. The second was cost: intelligence was becoming cheaper, and long-horizon tasks were benefiting the most, with Opus 5.5 compared against Opus 5 as the example.